**Q: Don't I need a Team or Enterprise plan to use Claude for Small Business?**

No. Anthropic's September 10, 2026 article on the Claude SMB Tour says Claude for Small Business is available on any plan. It is a Claude Cowork plugin, built alongside QuickBooks, PayPal, HubSpot, Canva, DocuSign and other small business tools, that connects Claude to the tools owners already use and handles back-office work. To get started, Anthropic recommends installing it and then asking Claude to "help me get onboarded onto the small business plug-in." The recommendation comes from Lina Ochman, Anthropic's Head of U.S. SMB, who wrote the article.